**Meeting minutes: choosing a Microsoft Foundry hosting for two effort-tuned features**

*Background.* Both features call the Messages API and set `output_config.effort`, which governs how many tokens Claude spends on each response. The drafting feature uses Claude Sonnet 5.6. The analysis feature uses Claude Mythos 5.2.

*Item 1: the two hostings.* Tomasz reported that effort support on Microsoft Foundry splits by hosting. The hosted on Anthropic option lists 18 models. The hosted on Azure option lists Claude Haiku 5.5, Claude Sonnet 5, Claude Sonnet 5.5, Claude Sonnet 5.6, Claude Opus 4.8, Claude Opus 5 and Claude Opus 5.5, and nothing else. Each lists the Messages API only, which suits both features since neither uses Managed Agents.

*Item 2: drafting.* Claude Sonnet 5.6 is listed under either hosting. Adaeze added that its one Messages API gap among cloud platforms is Amazon Bedrock, which names it just for Managed Agents.

*Item 3: analysis.* Microsoft Foundry (hosted on Azure) lists no Claude Mythos model for effort. Asked about Claude Platform on AWS as a fallback, Tomasz said it is the other platform with no Mythos entry. Claude Mythos 5.2, Claude Mythos 5.1 and Claude Mythos 5 all appear on Microsoft Foundry (hosted on Anthropic) and on both Claude Models on Google Cloud offerings.

*Decision.* Both features go to Microsoft Foundry (hosted on Anthropic), the hosting that lists effort for both models.

*Action.* Adaeze will evaluate effort levels on each feature's own tasks before deployment.